**Q: How does a hook script see what Claude Code is about to do, and how does it say no?**

The example command hook scripts in the plugin-dev hook migration guide read the hook input from stdin with `input=$(cat)` and then extract fields with jq. For the Bash tool they use `jq -r '.tool_input.command'`, and for the Write tool they use `jq -r '.tool_input.file_path'`. To reject an operation, a script writes to stderr and runs `exit 2`. What it writes can be a plain message, such as "Dangerous command detected", or a JSON object. This excerpt comes from the guide's `validate-write.sh`:

```bash
#!/bin/bash
input=$(cat)
file_path=$(echo "$input" | jq -r '.tool_input.file_path')

# Check for path traversal
if [[ "$file_path" == *".."* ]]; then
  echo '{"decision": "deny", "reason": "Path traversal detected"}' >&2
  exit 2
fi
```